An indie game studio runs an agent that fixes level scripts: read a file, edit it, run the level, edit again. It also has a chat where designers upload a long design document and discuss it all afternoon. Both resend a growing history, and both feel slow and expensive.

Claude prompt caching, which lets the API resume from an already processed prefix, benefits both. It enhances performance for agentic tool use with multiple tool calls and iterative code changes, where each step typically requires a new API call. It also reduces cost and latency for extended conversations, especially with long instructions or uploaded documents.

On the Messages API, opt in with automatic caching, shown in Python:

```python
client = anthropic.Anthropic()

response = client.messages.create(
    model="claude-opus-5-6",
    max_tokens=1024,
    cache_control={"type": "ephemeral"},
    system="You fix level scripts for a platform game.",
    messages=[{"role": "user", "content": "Fix the broken door trigger."}],
)
```

In Managed Agents, caching is always on.